Tomas administers SharePoint for a university department. Faculty want Claude to search course documents, and he plans to grant search on the teaching site alone, leaving the other sites out.

The Microsoft 365 connector for Claude can't be scoped that way on work or school accounts. Its two SharePoint search tools are `sharepoint_search`, which searches documents and pages, and `sharepoint_folder_search`, which finds folders by name. Both use the `Sites.Read.All` and `Files.Read.All` permissions. Site-specific permissioning with `*.Selected` permissions isn't supported, because the underlying search is tenant-wide.

What limits the results is each person's own access. The permissions are delegated, meaning Claude acts as the signed-in user, so a lecturer can't bypass SharePoint sharing settings or folder permissions. Tomas controls what each lecturer can find through Claude by managing that lecturer's access in SharePoint itself.